**Q: I downloaded a chat file through the Claude Compliance API and my checksum doesn't match the `md5` from the metadata call. I figured the metadata hash was the source of truth. Is my download bad?**

Not necessarily, because the metadata hash isn't the authoritative one. The file `/content` endpoint sets a `Content-MD5` header computed over the exact bytes it served. The `md5` field from the Get file metadata endpoint (`GET /v1/compliance/apps/chats/files/{claude_file_id}`) was recorded at upload time. When the two disagree, the `Content-MD5` header is authoritative, so verify your download against it.

Check the encodings too. `Content-MD5` is base64 per RFC 1864, while `md5` is lowercase hex. Convert both to the same form before comparing them with each other or with your own checksum.